"They have stopped asking whether AI belongs in the software development lifecycle and started asking how to operationalize it," Caylent's team said of software-intensive enterprises. Anthropic's case study of the cloud consultancy reported that these were the companies among which demand was concentrating. The work in demand was that of Caylent's Anthropic Consulting and Engineering practice, ACE.